**Any way to block hand edits to Claude Tag up front, rather than overwriting them later?**

Terraform owns our Claude settings for Slack. People still change things manually, the next deploy flips them back, and everyone's confused. I'd like prevention, not cleanup.

**Answer:** Use Claude Tag read-only mode. It stops most manual edits to Claude Tag settings before they happen, which fits your setup. Without it, the edits go through, and the next `terraform apply` undoes most changes made outside Terraform.

Mind the word "most" in both cases: read-only mode doesn't promise to block every manual edit, and an apply doesn't promise to revert every one. The `anthropic_beta_claude_tag_*` Terraform resources work through the Claude Tag API, which is in beta and available only to Claude Enterprise organizations.